**Q: For RAG with Claude and LlamaIndex, do I have to open each file myself and read it into a string first?**

The Claude Cookbook example doesn't do that. Its Python notebook "RAG pipeline with LlamaIndex" (March 1, 2024), a basic retrieval-augmented generation pipeline using Claude Opus 5.5, points LlamaIndex's `SimpleDirectoryReader` at a folder and calls `load_data()`:

```python
from llama_index.core import SimpleDirectoryReader

documents = SimpleDirectoryReader("./data/paul_graham").load_data()
```

The argument is the directory path, `./data/paul_graham`, rather than a file name. That folder holds `paul_graham_essay.txt`, the Paul Graham essay that the notebook downloads in the previous step. The resulting `documents` variable is what the notebook indexes next.